Say a back-end service written in a language other than Swift has to call Claude's Messages API directly. The Client SDKs fit that need. The Swift package for Apple's Foundation Models framework does not, since it exposes only a provider conformance plus types such as `AuthMode`, `ClaudeServerTool`, `ClaudeServerToolActivity`, `ClaudeModel` and `ClaudeLanguageModel` that set the provider up and report on it. That beta package, Claude for Foundation Models, is no general-purpose Messages API client.